A board member with a finance background asks why the company should revisit its software security now instead of at the next annual review. Anthropic gave its own answer when it released Claude Security in public beta. It argued that AI is compressing the timeline between vulnerability discovery and exploitation, that is, between finding a flaw and using it in an attack. In Anthropic's view, today's models are already highly effective at finding flaws in software code, and the next generation will be more capable still and particularly effective at autonomously exploiting those flaws. It urged organizations to prepare for a world in which working exploits are much easier to discover. Anthropic believes the right response is to give defenders access to frontier capabilities, through Claude directly and through its partners.